**Troubleshooting: `detection_timeout` appears in a Claude code execution result**

*Symptom.* An application uses the Claude API's code execution tool with programmatic tool calling, the feature that lets code in the sandbox call the request's other tools. A result comes back in its ordinary shape, but `return_code` is non-zero and the output contains a `detection_timeout` status message.

*Cause.* Each Python cell in programmatic tool calling is held to 90 seconds of wall-clock time. A cell that runs past that limit yields exactly this response: a normal code execution result carrying a non-zero `return_code` and the `detection_timeout` message.

*What it is not.* The `execution_time_exceeded` error code signals a separate event. The API returns it when an entire tool call goes over the maximum execution time. Handling code that watches only for that error code will miss a cell-level timeout, because the cell timeout arrives as a regular result.

*What to change.* Look at the tool version in the request. Programmatic tool calling first appears in `code_execution_20260120`, along with REPL state persistence. `code_execution_20260521` shares that runtime, and its tool description tells Claude about the 90-second per-cell limit so that Claude can plan long-running cells around it:

```python
tools = [{"type": "code_execution_20260521", "name": "code_execution"}]
```

This Python tool definition does not lengthen the limit, since the runtime is unchanged; it makes the limit known to the model. The switch requires no `anthropic-beta` header, as none of the current versions needs one, and any legacy code execution beta header already being sent remains a valid opt-in.